**Most of what I ask Claude for never repeats, so building Skills seems pointless for me. Is there anything from that approach I can still use?**

There is one habit that carries over. Whenever you hand Claude work that matters, name three things: the format, the tone and an example of what good looks like. The format is the shape of the output, the tone covers who it is for and how it should read, and the example is a real result you were happy with.

These are the same three things you would describe when creating a Claude Skill. If you later catch yourself naming them twice for the same task, that is your cue to package them into a skill.